**Detecting a wrong password in Zoom Component View**

Showing a user that their meeting password was wrong requires knowing why the join failed. In the Zoom Meeting SDK for Web's Component View, the code for the failure sits in `error.reason`, for example `'WRONG_MEETING_PASSWORD'`, with a description alongside in `error.message`. As the Zoom plugin's error-code reference in Anthropic's knowledge-work-plugins repository shows, the app obtains that object by wrapping `await client.join({...})` in try/catch.

```javascript
try {
  await client.join({
    // ... options
  });
} catch (error) {
  if (error.reason === 'WRONG_MEETING_PASSWORD') {
    alert('Incorrect password');
  }
}
```